An office administrator at a landscaping firm is asked why a simple paperwork task took all afternoon. He opened one program to change a quote, another to join the attachments, and then spent twenty minutes looking for a file. He wants to know whether any tool is aimed at that pattern.

The PDF.net listing in the Claude marketplace builds its case on it. "Working with PDFs can be slow," the listing says, and it names four causes: people convert to Word to edit, switch tools to merge, pay extra to translate, and dig through folders to find the file. The listing's own claim is that "pdf.net puts all of it in one chat." For the administrator, that would mean handling those jobs in a Claude conversation with the PDF.net plugin added.